**Downloads from remote sessions after a new device policy**

At a video production shop, the editors who script their pipelines each applied the Claude Desktop configuration locally on their own computers. They use Claude Desktop on third-party (3P) and regularly pull files down from sessions on an SSH host or in Windows Subsystem for Linux (WSL). Lena, the administrator, is about to push the first Claude Code administrator policy to those computers and asks what could break.

File downloads are one thing to check. The policy she is creating is Claude Code managed settings, which are separate from the Claude Desktop configuration. If users applied their Claude Desktop configuration locally, new managed settings on the device can limit file downloads from SSH and WSL sessions. Lena's editors match that condition, so she checks this side effect before deploying and sends the settings to a test machine first.